Execution of some tools is handed from the agent to you in Claude Managed Agents (beta), and the handoff needs a signal in each direction. First the agent announces the call and holds. Then your program does the work, for example looking up an order, and reports what it found. These are custom tools: the announcement arrives as an `agent.custom_tool_use` event, and the answer that ends the wait is a matching `user.custom_tool_result` event.